**Where's the toggle to enable MCP tasks on my Free plan account?**

There isn't one. No setting turns MCP tasks on for an account. MCP tasks are long jobs, such as report exports or builds, that an MCP server runs itself, and in two places only some accounts get them: new chats in the unified Claude experience on the Free plan, and recurring work that you schedule from a chat or from Cowork. If a tool that works only as a task fails in either place, run it from a Claude Code terminal session on a paid plan. New unified Claude experience chats on Pro, Max, Ultra, Team, and Enterprise plans can use tasks through claude.ai connectors that support them.